`prompts/06-post-parity.md` was added to Anthropic's Claude Code Migration Kit after Run 2, the C → Rust port of tinyexpr on 2026-06-11. That run revealed two gaps: Step 6 had no defined done-gate, and BUG(port) markers had no post-parity process. A BUG(port) marker flags a defect in the original code that the port reproduces bug-for-bug and fixes only after parity. The kit's RUN-NOTES.md records both fixes: the done-gate was defined, and the new prompt was written.